**The top-ranked credential in Claude Code, and what overrides it**

When Claude Code has several credentials to choose from, those of a cloud provider outrank API keys, tokens, profiles, and `/login`. They come into play once any of three environment variables is set: `CLAUDE_CODE_USE_FOUNDRY`, `CLAUDE_CODE_USE_VERTEX`, or `CLAUDE_CODE_USE_BEDROCK`. If model requests still don't use the cloud credentials, check for an active sign-in to an organization's Claude apps gateway, because the gateway token is used instead for as long as that sign-in lasts.